Linked organizations are the organizations held by a parent organization, which a company with Claude Enterprise normally also has. Either kind can be linked: a Claude Console organization, used for building with the Claude API, or a Claude Enterprise organization, used for Claude apps such as claude.ai. Being linked is not required of a Claude Console organization, which can also stand alone with no parent above it.